**Q: If my Claude Code mod draws some UI, can other people's mods customize it? Also, can I change how my command looks in the `/` menu?**

Yes to both, from Claude Code 2.1.333 (November 30, 2026).

That release added `$.ui.render`, with which a mod draws a component that other mods can wrap, restyle or replace. Another mod could, for instance, put its own content around your component, change its look, or draw something else in its place.

For the slash menu, the release added `CommandRow`, which lets mods draw a command's slash menu label. Use `$.ui.render` for a component that is open to other mods, and `CommandRow` for the label of a command.